**`video-statistic-data-change` (Zoom Video SDK for Web)**

`video-statistic-data-change` supplies video statistics in the Zoom Video SDK for Web. The payload provides `data` and `type`. Inside `data` are `fps`, `width`, `height`, `bitrate` and `avg_loss`, the last being packet loss. The field `data.encoding` shows the direction: true for sent video and false for received video. The Zoom plugin's event-handling guide logs the figures like this:

```javascript
client.on('video-statistic-data-change', (payload) => {
  const { data, type } = payload;
  // data.encoding: true=send, false=receive
  console.log('Video stats:', {
    fps: data.fps,
    resolution: `${data.width}x${data.height}`,
    bitrate: data.bitrate,
    packetLoss: data.avg_loss,
  });
});
```